**Q: Why did Anthropic make MCP open source, and why add MCP Apps on top of it?**

Anthropic gave its reasons on January 26, 2026, when it announced interactive connectors in Claude. About the Model Context Protocol (MCP), it said: "We open sourced MCP to give the ecosystem a universal way to connect tools to AI." About MCP Apps, the extension that lets an MCP server deliver a rich user interface, it said it was extending MCP further so developers can build interactive UI on top of it, wherever their users are. By Anthropic's account, then, MCP supplies the universal connection between tools and AI, and MCP Apps adds interactive UI to it.